The usage analytics dashboard in the Claude admin console is where administrators download CSV exports of Team and Enterprise plan usage. These files are how spend is tracked for Claude for M365, which covers Claude for Excel, PowerPoint, Word, and Outlook. The exports apply when users sign in with their Claude accounts directly. They do not apply when the add-ins connect through a third-party platform such as Amazon Bedrock or an LLM gateway.